**Temporary files in agentic coding and the sentence that removes them**

Temporary files are new files, especially Python scripts, that Claude's latest models (the current range includes Claude 4.6 and later and Claude Haiku 4.5) might create to test and iterate before saving final output. They act as a scratchpad and can improve outcomes, particularly in agentic coding. Removing them is a matter of preference. If you want fewer files left behind, add this instruction:

```text
If you create any temporary new files, scripts, or helper files for iteration, clean up
these files by removing them at the end of the task.
```